Jonas writes backend services and uses browser automation perhaps once a week. He added the browser server to his project's `.mcp.json`, and now descriptions of its tools take up room in every Claude Code conversation, including the many that never touch a browser.

Moving the server solves this. A Claude Code subagent runs in its own context window, and its `mcpServers` frontmatter field accepts inline MCP server definitions. A server defined inline there, rather than in `.mcp.json`, stays out of the main conversation entirely, so its tool descriptions consume no context in it.

Jonas removes the entry from `.mcp.json` and puts it in a subagent:

```yaml
---
name: browser-tester
description: Tests features in a real browser using Playwright
mcpServers:
  - playwright:
      type: stdio
      command: npx
      args: ["-y", "@playwright/mcp@latest"]
---
```

For a file in the project's `.claude/agents/`, he must trust the folder before the server loads.